**We run Claude Enterprise. With Google Docs cataloging enabled, I assume staff still have to point Claude at the specific files they want searched?**

They don't. Anthropic's April 15, 2025 announcement says that Google Docs cataloging uses secure retrieval augmented generation techniques, in which relevant content is retrieved and used to produce the answer. Working from a specialized index of the organization's documents, Claude can search across them without the user specifying exact files. On data handling, Anthropic describes the feature as having enterprise-grade security that keeps data within the organization's control, and says that Claude maintains the confidentiality of the organization's knowledge while answering.